A search marketing consultant audits a client's multilingual Shopify store and worries about the parts that shoppers rarely see: page titles in search results, language signals for search engines, and links between language versions. Reversia, a Shopify translation platform, uses Claude for these content types, which often go unaddressed in localization, the work of adapting a store to another language. According to Anthropic's Reversia case study, Claude covers metafields and metaobjects, SEO (search engine optimization) title tags, meta descriptions, hreflang attributes, canonical URLs, and internal cross-language linking. Reversia also preserves every URL, so shoppers experience identical navigation in any language. Reversia's primary translation model at the time of the case study was Claude Sonnet 4.6.